A shipping port's developer is drawing up an automation plan for Claude in Slack and has listed "set company-wide defaults from code" as step one. Which layers exist, and which can a script reach?

Claude Tag settings exist at three levels, each called a Claude Tag scope. From nearest to broadest they are the channel, its workspace and the organization's Slack defaults. The Claude Tag API (beta, Claude Enterprise organizations only) changes the first two, through Update Slack Channel and Update Slack Workspace. The third is not changed through the API: an organization owner edits it in claude.ai, mostly on the **Slack** page. Step one belongs to the owner.

Some channels can have one more level. This holds for a code channel, which is one started from another channel, and for a channel shared across an Enterprise Grid.